On Monday morning the help desk at a property management company fills with identical tickets. Everyone who opened Claude in their email client for the first time saw "Need admin approval". Keisha, who deployed it, is puzzled, because the model itself runs on the company's AWS account.

The Claude add-in for Outlook reads the user's mailbox and calendar through Microsoft Graph. Graph access requires a one-time, tenant-wide admin consent, and that requirement holds regardless of which cloud serves the model. When the consent step is skipped, every user hits the approval message on first open.

The claude-for-msft-365-install plugin provides the step as a command that produces the Azure admin consent URL for the add-in's app registration:

```
/claude-for-msft-365-install:consent
```

It should be run before deploying the Outlook manifest. Keisha has an admin grant the consent once for the whole tenant.